An early causality rating need not be final: an adverse event judged only "possibly related" shortly after it is discovered can be marked as needing more information and later raised to "probably related" or "definitely related". This applies to events where some evidence points to the study intervention, such as reasonable timing after administration, but the participant's clinical condition or concomitant events may also have played a part. Anthropic's clinical-trial-protocol skill (anthropics/healthcare repository) includes an NIH/FDA protocol template whose five-category example scale names this grade "Potentially Related".